**Worked Example: An Employment Question in Paxton Legal Research**

Consider an associate who has an employment law question and uses Paxton Legal Research in Claude. The connector lets Claude search U.S. statutes, regulations, rules and case law, along with indexed decisions of the EEOC (Equal Employment Opportunity Commission) and NLRB (National Labor Relations Board).

She follows the approach that the Paxton listing recommends. Her first message names the jurisdiction and states one specific question. She then asks Claude to find the relevant authorities and to read the passages that support them. She also asks Claude to mark which statements are holdings, the points a decision actually decides, and which are arguments or quoted material.

Next she checks the work herself by following the citations. Paxton Legal Research lets her open the source links and retrieve the full text of a source. For a case, she can inspect its citation relationships, which are the links between cases that cite one another, and whatever status information is available.

Suppose one case turns up in her search and appears in several citation relationships. That result does not finish the job. Paxton's listing warns that legal research requires professional review, and it states: "Search results and citation relationships do not establish that an authority is controlling, current, or sufficient for a legal proposition." The associate therefore decides through her own professional review whether the case governs, whether it is still current, and whether it is enough to support her point.